An operations lead at an online store plans to generate creatives from shell scripts and a CI runner, and he wants the plainest way to get the tool onto each machine. For the QuickDesign CLI (`@quickdesign/cli`), that is the npm route, which its README calls best for standalone CLI users and scripted or CI use:

```bash
npm install -g @quickdesign/cli
quickdesign init
```

The first line installs the `quickdesign` binary. The second is a one-time bootstrap that, among other steps, copies the Claude Code skill into `~/.claude/skills/quickdesign/`. Node.js 18.17 or later is required, and that applies equally to the other route, the Claude Code plugin marketplace.

On a borrowed laptop where he doesn't want a global install, he can run it once through npx:

```bash
npx -y @quickdesign/cli init
```